A small architecture studio uses the Claude API to draft project summaries from meeting notes. It has a Claude Team plan with three Standard seats and two Premium seats. Midway through the month it adds a Premium seat for a new hire, and the developer is puzzled that the API balance doesn't grow that day.

Team plans include a pooled monthly API credit, at $20 USD per Standard seat and $100 USD per Premium seat, up to $500 USD. Every monthly credit, the very first one included, is calculated from the seats on the plan when that billing month begins.

The studio started the month with 3 × $20 + 2 × $100, so it received $260 USD. The new seat counts when the following billing month starts, and that credit will be $360 USD.